**Q: I installed Claude's desktop app ages ago. Is that copy fine for trying out the MCP server I just built?**

Update it first. Testing a Model Context Protocol (MCP) server with Claude for Desktop calls for the app to be installed and on the latest version, so an old installation should be brought up to date before you begin. The latest version is available at https://claude.ai/download, and anyone who doesn't have the app yet can install it from that address. In this setup Claude for Desktop acts as the MCP host, the application that launches your server and connects to it. After the app is current, you add your server to its `claude_desktop_config.json` configuration file, save, and restart Claude for Desktop.